Effort is a setting that a developer chooses for each request on Claude Platform, and it trades cost for intelligence. Its default value is not the same for every model. Claude Opus 5.5 defaults to `medium`. Claude Sonnet 5.5 defaults to `high`. Claude Fable 5.2 defaults to `high` on the Messages API. A comparison of these models "at their defaults" therefore sets Claude Opus 5.5 at `medium` against the other two at `high`.